**How do I replace an environment key that my restored database doesn't know?**

*Self-hosted Claude Managed Agents on Kubernetes. `helm upgrade` keeps failing since the restore. Can I just delete the Secret?*

Read the log first, because deletion is right for only one error. Rerun the server's `helm upgrade`, and while it waits, use a second terminal:

```bash
server=$(kubectl -n cma-server get deployment -l anthropic.com/role=server -o jsonpath='{.items[*].metadata.name}')
kubectl -n cma-server logs job/$server-environment-<environment-name>
```

`$server` holds the server Deployment's name, and the environment name comes from `environments` in the server values file. If you see `Secret {namespace}/{name} records key {key}`, delete it:

```bash
kubectl -n <namespace> delete secret <name>
```

One more `helm upgrade` recreates the Secret with a new environment key. For any other error, leave the Secret in place and fix that error.